Halfway through a debugging session on his desktop, Yusuf has to leave for a dentist's waiting room. He doesn't want to abandon the session, so he needs a way to carry on from his phone.

Remote Control connects the Claude app for iOS or Android to a Claude Code session running on his own machine. Because his session is already open, he runs this inside it:

```text
/remote-control
```

To start a session this way from the beginning, he would run this on the computer:

```bash
claude remote-control
```

Next he either scans the QR code that the terminal can display, or opens the Claude app, taps **Code**, and picks the session from the list. He needs a claude.ai account, and the desktop has to stay on with Claude Code or the Desktop app running.